Every job in a subtitle-translation service starts with a different film's dialogue, placed at the very top of the Claude API prompt. Hoping to cut costs, the developer added `cache_control` to each request, and no request has ever read anything back.

Prompt caching works by prefix match: a request reuses a stored entry only when its opening bytes are identical up to the `cache_control` marker. If the first 1K tokens differ per request, no reusable prefix exists. Each marked request pays the cache-write premium and gets zero reads, so the marker should be left off.

The advice changes if requests begin with a large fixed preamble, such as shared instructions or few-shot examples, followed by the dialogue. The marker then belongs at the end of the shared portion and not on the varying text.